`Anthropic\Aws\Client`, `Anthropic::AWSClient` and `aws::Client` are the PHP, Ruby and Rust names of the beta SDK client for Claude Platform on AWS. PHP installs it with Composer:

```bash
composer require anthropic-ai/sdk aws/aws-sdk-php
```

Ruby installs two gems:

```bash
gem install anthropic aws-sdk-core
```

Rust enables the `aws` feature of the `anthropic` crate and adds `tokio`:

```bash
cargo add anthropic --features aws
cargo add tokio --features macros,rt-multi-thread
```